"HIPAA-ready" is the term Anthropic uses for a Claude product that is configured to support an organization's HIPAA obligations under its Business Associate Agreement (BAA) with Anthropic. The term describes how the product is configured. It does not shift responsibility for compliance: an organization that uses a HIPAA-ready Claude product remains responsible for its own compliance.